The staging run for a public library's reading-recommendation chat came back clean: after the switch from Claude Sonnet 4.6 to Claude Sonnet 5.6, not one Messages API request failed. The developer is ready to call the migration finished.

A clean error log covers only part of the move, because several Claude Sonnet 5.6 changes affect an application while every request succeeds. A request that sets no effort level now runs at `medium`, where Claude Sonnet 4.6, Sonnet 5 and Sonnet 5.5 used `high`. Token counts shift as well: compared with Sonnet 4.6, the same text produces about 30 percent more tokens, depending on the content. The API also drops thinking blocks, which hold Claude's earlier reasoning, when the target model can't read them.

The developer should set `high` or test several effort levels, compare token usage on a few whole requests, and check any code that moves conversations between models.